# How to steer a running BetaToolRunner (Anthropic TypeScript SDK)

A `BetaToolRunner` is the object returned by `anthropic.beta.messages.toolRunner()` in the Anthropic TypeScript SDK. It is a beta helper that loops between the model and your tools. Four of its methods let you adjust a run without rebuilding it.

**Add messages.** Pass each message to `pushMessages()` as its own argument, and it joins the conversation history.

```ts
runner.pushMessages(
  { role: 'user', content: 'Please also consider this information...' },
  { role: 'assistant', content: 'I understand, let me factor that in.' },
);
```

**Schedule a compaction.** Calling `compactBeforeNextTurn()` does not compact immediately; the compaction happens once the current turn has finished. The method accepts the same config as the `compaction` param of `messages.create()`, and with no argument it uses `{ type: 'summarize' }`.

```ts
runner.compactBeforeNextTurn();
```

**Update request options.** `setRequestOptions()` sets things such as headers or an abort signal, and the new values apply to future API calls and tool executions. Supply an object directly, or supply a mutator function when existing options should be preserved.

```ts
const controller = new AbortController();
runner.setRequestOptions({ signal: controller.signal });

runner.setRequestOptions((prev) => ({
  ...prev,
  signal: controller.signal,
}));
```

**Inspect tool results.** `generateToolResponse(signal?)` gets the tool response for the latest assistant message when that message has tools to execute. Check the result before reading it, as in the loop below. An `AbortSignal` given as the argument reaches the tools' `run` methods; without one, the signal in the request options is used.

```ts
for await (const message of runner) {
  const toolResponse = await runner.generateToolResponse();
  if (toolResponse) {
    console.log('Tool results:', toolResponse.content);
  }
}
```